# Filing a Claude Code bug while Claude is still answering

Halfway through a long response, Adaeze sees Claude Code display something odd. Her habit, formed on an older install, is to jot the problem on a sticky note and wait for Claude to finish before reporting it.

She can drop that habit. When she runs `/bug`, the command that reports a bug or shares a conversation, while Claude is responding, Claude Code opens its dialog immediately. Before v2.1.232, Claude Code queued the command until the turn finished, which explains the wait she remembers. Anyone still on a version earlier than v2.1.232 gets the queued behavior.

Her team's old onboarding notes also treat `/bug`, `/share`, and `/feedback` as the same thing. That held before v2.1.212, when `/bug` and `/share` were aliases of `/feedback`. Today `/share` is an alias of `/bug`.